**Matching the task to the model setup in Claude Code**

A short task with little planning, or a job where each turn calls for the strongest model, is better served in Claude Code by switching the main model. A different pattern appears in a large refactor, a hunt for an error that keeps returning, or work that deserves an independent check before Claude calls it finished. There the task is long and has many steps, most turns are routine, and the plan decides the result. That pattern is what the advisor tool suits: a second, usually stronger model consulted at key moments. The advisor is deprecated and turns off in January 2027.